When you need to look up how one particular user belongs to one particular Workspace, the Claude API has an organization endpoint for the job. You supply the Workspace's ID and the user's ID, and you get back that user's membership record for that Workspace as a `WorkspaceMember` object. The endpoint that performs this single-record lookup is called Get Workspace Member, and its path starts with `/v1/organizations/workspaces/`.